**Q: I'm building a settings screen that shows what each connected MCP server supports. Right now I fire off a list call for tools, another for prompts and another for resources just to see which ones work. Is there something tidier?**

Use `server/discover`. In the Model Context Protocol (MCP) specification version 2026-07-28, this one request returns the server's identity, its capabilities and its supported protocol versions together. Your screen can present the supported capabilities from that single response, which replaces probing with separate `tools/list`, `prompts/list` and `resources/list` requests. A client does not need the call in order to use the server, but presenting server information is one of the two situations where it is useful. The name and version in `serverInfo` are self-reported, and display is one of their intended uses.